**Two kinds of value for Python's `open_telemetry` argument**

`open_telemetry`, an argument of the Anthropic Python SDK client, accepts `False` or a dict. `False` turns OpenTelemetry spans off for that client. A dict holds settings: `tracer_provider` and `conversation_id` sit at the top level, while `content_mode` goes inside `traces`. Here `provider` is an OpenTelemetry `TracerProvider`:

```python
quiet_client = Anthropic(open_telemetry=False)

client = Anthropic(
    open_telemetry={"tracer_provider": provider, "traces": {"content_mode": "content"}}
)
```

Once the argument is set, it overrides every `ANTHROPIC_OPEN_TELEMETRY*` environment variable.